**A teammate reviewing my PHP code noticed that our Claude Managed Agents agent lists the GitHub MCP server with no token at all. Did I leave something out?**

The agent definition is correct as it stands. In Claude Managed Agents, the agent declares an MCP server without auth. The credential lives in a vault, which is a store for MCP server credentials such as a GitHub MCP credential or an OAuth credential for Slack's MCP server. Each session attaches it through `vaultIDs`.

In the Anthropic PHP SDK, where these calls sit under `$client->beta`, session creation looks like this, with `$agent`, `$environment` and `$vault` already created:

```php
$session = $client->beta->sessions->create(
    agent: $agent->id,
    environmentID: $environment->id,
    asyncTools: ['type' => 'enabled'],
    vaultIDs: [$vault->id],
);
```

Your reviewer should look for the `vaultIDs` line there.